**`claude_code_security_scan_project_member_updated` (Compliance API activity)**

`claude_code_security_scan_project_member_updated` records a grant, change or revocation of one person's access to a Claude Code Security scan project. The Compliance API returns it from `GET /v1/compliance/activities`. Its `member_id` is the tagged ID of the member whose access changed, and `scan_project_id` identifies the project. The `action` field is `"member_added"`, `"member_removed"`, `"member_role_changed"` or `"unspecified"`. One exception applies to `"member_removed"`: it is also recorded for a member who becomes the project's owner and keeps access.